**Why an MCP requestor leaves pagination tokens untouched**

Decoding a pagination token to read its contents, or editing it before sending it back, breaks a MUST-level rule in the experimental tasks feature that the Model Context Protocol shipped in its `2025-11-25` specification. The party paging through tasks, called the requestor, has to handle the token as an opaque value. The rule appears in the task listing requirements of SEP-1686 (Tasks, created 2025-10-20), now kept as a historical record of that design, and it governs the cursors used with the `tasks/list` method.